A short, prioritized to-do list for the day is something a real estate agent can request from Claude once Claude is connected to the agent's BoldTrail account. The same connection allows new tasks to be created, existing ones to be marked complete, and appointments with contacts to be booked. The BoldTrail plugin in the Claude marketplace provides these functions.